A game studio wants an agent to look through its level-editor codebase, and a developer has been pasting source files into prompts by hand. Claude Managed Agents can mount a GitHub repository as a session resource, meaning something attached to the session when it is created. In the Go SDK's beta namespace, the repository goes in the `Resources` slice:

```go
session, err := client.Beta.Sessions.New(ctx, anthropic.BetaSessionNewParams{
    Agent:         anthropic.BetaSessionNewParamsAgentUnion{OfString: anthropic.String(agent.ID)},
    EnvironmentID: environment.ID,
    Resources: []anthropic.BetaSessionNewParamsResourceUnion{
        {
            OfGitHubRepository: &anthropic.BetaManagedAgentsGitHubRepositoryResourceParams{
                URL:                "https://github.com/org/repo",
                MountPath:          anthropic.String("/workspace/repo"),
                AuthorizationToken: "ghp_your_github_token",
            },
        },
    },
})
```

`URL` identifies the repository, `MountPath` sets where it is mounted, and `AuthorizationToken` holds the GitHub token. Of the three, `MountPath` is the one wrapped in `anthropic.String`. The agent and environment already exist before this call.